Leon's debugging log for Claude Code is a jumble: he can't tell which activity belongs to which message he sent.

Claude Code mods give him a unit for grouping. A turn is everything Claude does in answer to one prompt, and a mod follows it by registering hooks, JavaScript event handlers, for `turn.start`, `turn.step`, and `turn.complete`. The `turn.start` event fires when a turn begins. A hook can only observe it, so it does its work and returns `next(e)`. Its `e.turnId` identifies the same turn in the other two events.

```javascript
on('turn.start', async ($, e, next) => {
  $.ui.log('turn started: ' + e.turnId)
  return next(e)
})
```

A subagent's turn also fires `turn.start`, with `e.agentId` set, which requires Claude Code v2.1.299 or later.